**`.logs/actions/{date}.jsonl` in the email-agent demo**

`.logs/actions/{date}.jsonl` is the path pattern for action execution logs in the email-agent demo, a TypeScript example in the anthropics/claude-agent-sdk-demos repository. An action is an operation that the user triggers with one click in the chat interface. Under the demo's Actions Specification (v2), all action executions are logged to these JSONL files, whose names come from the date. The folder sits at `agent/custom_scripts/.logs/actions/`. The logs serve two purposes: they form an audit trail, and they support debugging.